**Code review: selecting a model in Claude for Foundation Models**

The change under review uses Claude for Foundation Models, the beta Swift package that serves Claude through Apple's Foundation Models framework. Here `auth` holds the app's credential setting.

```swift
let model = ClaudeLanguageModel(name: .opus5_5, auth: auth)
let session = LanguageModelSession(model: model)
```

**Comment 1, approved.** The `name:` argument takes a value of type `ClaudeModel`, and `.opus5_5` is one of the compiled-in constants. A constant also carries the model's capabilities, meaning the description of what that model accepts, so nothing more has to be declared here.

**Comment 2, naming.** The author asked how constants relate to API model IDs. They mirror them: `.opus5` stands for `claude-opus-5`. To see which constants your installed version has, look at `ClaudeModel` in Xcode. New models arrive as new constants in package releases.

**Comment 3, the follow-up task.** The ticket mentions trying an ID that has no constant yet. Construct the value yourself and state its capabilities explicitly. The ID below is a placeholder:

```swift
let custom = ClaudeModel(
  id: "claude-experimental-x",
  capabilities: .init(samplingParams: false, effortLevels: [.low, .high])
)
let customModel = ClaudeLanguageModel(name: custom, auth: auth)
```

**Comment 4, optional arguments.** Leaving out `baseURL` is fine, since it defaults to `https://api.anthropic.com`. The initializer additionally accepts `timeout`, and `serverTools` for server-side tools, should a later change need them.